# How to check an LLM gateway for preserved thinking before a Claude Desktop on 3P rollout

Run these checks if your Claude Desktop on 3P users will reach models with preserved thinking through your LLM gateway. On such models, every thinking block is bound by the provider to the `system`, `tools`, and `messages` content ahead of it. Sessions replay earlier thinking blocks on later turns, so a change to that content can get the request rejected.

**Step 1: Capture both sides of one request.** Take the request your gateway received from the session and the request it sent to the provider.

**Step 2: Compare three fields.** Put `system`, `tools`, and `messages` side by side. The only acceptable differences are `cache_control` markers, which are the prompt caching breakpoints. All other content in these fields should match.

**Step 3: Look at the start of `system`.** Claude Code puts an attribution block first in the `system` array. Confirm that it reaches the provider as the session sent it.

**Step 4: Test error forwarding.** Send an oversized request through the gateway and confirm that the client gets the provider's own status code and error body. This matters because of how a session recovers: given an unaltered rejection of its thinking blocks, it strips the earlier blocks and tries again, and the user sees only the reply.

**Step 5: Note which Claude Desktop versions are deployed.** Versions earlier than 18.19841.1 have no tolerance for a rewritten rejection. If the gateway changes its status code or swaps its message, every later message in that conversation fails. Version 18.19841.1 and later recover from some rewritten rejections but not all of them, so forward the rejection unchanged whichever version you deploy.